An engineer on a lab-data notebook has two captured requests with byte-identical bodies, yet Claude's earlier reasoning holds up in one and is invalidated in the other. The only difference is a feature flag that attaches an extra beta header for some users.

Preserved thinking on the Claude API runs a prefix check on each replayed `thinking` block, confirming that what preceded it is unchanged. Request headers are normally outside that comparison. There is one exception: a beta that makes the API inject a tool server-side, such as code execution or the web-search fallback, changes the tool set even though the body is the same.

So the engineer should compare headers as well as bodies, looking specifically for tool-injecting betas, and fix the flag's value for the life of each conversation. Other header differences can be ruled out.